**My client has always waited for a session to go from `idle` to `running` before showing a spinner. Since I began passing the first message at creation, it hangs. What changed?**

That transition never occurs for such a session. When you create a Claude Managed Agents session with a non-empty `initial_events` array (events supplied at creation), the agent loop starts in the same call and the session is created directly in `running`, skipping `idle`. Code that waits for `idle -> running` will wait forever. Check `status` on the create response to learn that work began, as in this Python SDK example:

```python
session = client.beta.sessions.create(
    agent=AGENT_ID,
    environment_id=ENVIRONMENT_ID,
    initial_events=[
        {"type": "user.message", "content": [{"type": "text", "text": "Review the auth module."}]},
    ],
)
if session.status == "running":
    print("Work has started")
```